How does an agent perform on a different model once its system prompt is gone? Claude Managed Agents can answer that in a single session, with the saved agent left as it is. The session names the replacement model, here `claude-opus-5-6`, and passes Python's `None` for `system` to clear the prompt. Both values go in an `agent_with_overrides` object:

```python
session = client.beta.sessions.create(
    agent={
        "type": "agent_with_overrides",
        "id": agent.id,
        "model": "claude-opus-5-6",   # this session's model
        "system": None,               # no system prompt in this session
    },
    environment_id=environment_id,
)
```